An invoice-scanning product has always stamped each tool answer with a true-or-false failure flag. After the developer began marking slow scans as still in progress, even healthy answers were refused, although their flag was false.

The flag is `is_error`, and the progress marker is the `status` field of async tools in the Claude Messages API. A single `tool_result` block can't hold both, and `is_error: false` counts as holding the field. The request returns the 400 error `` `status` and `is_error` cannot be sent together ``.

Keep `status` and delete `is_error` from the block. A scan that went wrong is then reported with `status` set to `"failed"`:

```json
{
  "type": "tool_result",
  "tool_use_id": "toolu_scan_1",
  "status": "failed",
  "content": [{"type": "text", "text": "The invoice page was unreadable."}]
}
```